**Comprehensive Agent**

Comprehensive Agent is the largest length tier for agent system prompts in plugin-dev's system prompt design guide for Claude Code plugins, at about 2,000-5,000 words. Such a prompt has a complete role with background, comprehensive responsibilities, a detailed multi-phase process, extensive quality standards, multiple output formats, many edge cases and examples within the system prompt itself. The guide adds an upper warning: "Avoid > 10,000 words", which it calls too long, with diminishing returns.